Cashiers at a food co-op ask a handbook bot about shift swaps and returns. Its developer pastes retrieved handbook passages into the prompt, labels them "[doc 1]" and "[doc 2]", and hopes the labels show up in the reply so staff can check the policy.

This is a RAG (Retrieval-Augmented Generation) application: it retrieves documents, and Claude answers from them. On Claude Platform, the feature for attributing such answers is the search result content block, `search_result`, a stable feature. Claude cites these blocks the same way it cites web search results, so the hand-made labels can go. In the Messages API, each passage becomes a block in a user message or a tool result:

```json
{
  "type": "search_result",
  "source": "kb://handbook-shift-swaps",
  "title": "Shift Swap Policy",
  "content": [
    {"type": "text", "text": "Post swap requests on the staff board two days ahead."}
  ],
  "citations": {"enabled": true}
}
```

Citations are off by default, so the `enabled` setting matters.